**Keeping every engineer inside an approved version range**

Dmitri runs IT for a game studio. His team has tested its internal tooling against a certain span of Claude Code versions. He wants a version floor that no engineer or repository can loosen, and he wants builds outside the span not to run.

That takes two kinds of control, both in Claude Code's managed settings. Setting the `minimumVersion` key there enforces an organization-wide minimum that user settings and project settings can't override, so background auto-updates and `claude update` won't install anything below it.

That key limits updates only, and by itself it won't stop an out-of-range copy from launching. To make Claude Code refuse to start outside a version range, Dmitri also sets the managed settings `requiredMinimumVersion` and `requiredMaximumVersion`, which mark the lower and upper ends of the range.